**Creating Contextual Embeddings: inputs and order**

Contextual Embeddings, as built in the Claude Cookbook contextual retrieval guide (September 13, 2024), need two inputs per chunk: the chunk itself and the complete file it was taken from. Both go to Claude, which returns a concise explanation of what the chunk contains and where it fits in the overall file. That explanation is prepended to the chunk, so it comes before the chunk text, and the combined text is what the embedding model converts into a vector. The guide applied these steps to every chunk in its codebase dataset.